**Shutting out a host completely, whatever the HTTP method, in Claude Tag**

When no method at all should reach a host, enumeration falls short. The Claude Tag API (beta, Claude Enterprise organizations only) accepts seven method names, and requests can use others, `PROPFIND` for one. A Bundle's block entry, the domain entry that refuses matching requests, ignores any method missing from its list. This `match` therefore has a hole:

```json
{"hosts": ["share.example.com"], "methods": ["GET", "HEAD", "POST", "PUT", "PATCH", "DELETE", "OPTIONS"]}
```

Replacing the list closes it, because `"methods": null` makes the block entry apply to every method.